When the proxy in a Claude Enterprise MCP tunnel stack won't connect to one particular MCP server, compare that server's address with the proxy's allowed ranges. Only the RFC 1918 private ranges are permitted by default, and the proxy refuses to connect to anything outside the permitted set. Allowing another address range that covers the server widens that set. The sign that this check is the cause is a proxy log line reading `IP validation failed`.